**Getting every chat in a Claude project to use the same document**

*I pasted our style guide into one chat in my project, then opened a second chat in the same project. Don't chats in a project share everything automatically?*

They don't. In a classic Claude project, context isn't shared across chats unless the information is added to the project knowledge base. You'll find the knowledge base on the right side of the project's main page. Click its "+" button and upload the style guide there. It accepts documents, text files and code snippets. Claude processes what you upload and uses it as context in all of your chats within that project.